APPROVE or PEND, never DENY: those are the only recommendations the AI makes in default mode, according to the README of Anthropic's Prior Authorization Review Skill (anthropics/healthcare), which adds that `rubric.md` holds configurable decision logic. The recommendation step itself names APPROVE, DENY and PEND as outcomes. It comes last, after gathering the request, checking credentials and codes, finding coverage policies, mapping extracted clinical data to their criteria and judging medical necessity. All of that work sits in a single subskill, "Intake & Assessment" (Subskill 1, file `references/01-intake-assessment.md`).